Lena, a brand designer at a fintech startup, is asked to "teach Claude what our stuff looks like" before colleagues begin generating screens. She knows the visual identity thoroughly but not how the app's forms and tables are built.

Her task is setting up a design system in Claude Design, the foundation that keeps every project true to the brand. The work has four steps:

1. Create the organization in Claude Design.
2. Complete the onboarding flow.
3. Upload brand assets, such as codebases, slide decks, or other design references.
4. Validate that Claude generates designs consistent with the brand.

Lena shouldn't do this alone. Anthropic recommends bringing in designers from both brand and product design, so the system covers brand identity as well as product UI patterns. A product designer fills the gap in her knowledge of the app.